Everything looked right on a fitness-program generator: correct helper, correct live-text option, and still a blank panel until the finished workout plan appeared all at once. The helper's instructions said simply to build the plan and hand it to the lead agent.

Those instructions are the cause. In a Claude Managed Agents (beta) multiagent session, a subagent's reply to its coordinator travels as an `agent.thread_message_sent` event, and that event is never previewed. Only plain assistant text is. A worker that does nothing but report back streams no deltas (incremental text pieces), even with a correct `event_deltas[]` opt-in on the right thread's stream.

The remedy is in the subagent's prompt. It must make the agent write the answer as a plain assistant message in its own thread first, and only then report to the coordinator, for example: "Write the full plan as your normal reply, then send it to the coordinator."